Being signed in with a Claude Enterprise account is the condition under which a session on a user's own machine is captured as a transcript. It applies to sessions in Claude Science, Cowork, Claude in Chrome, Claude Code, Claude for Microsoft 365, and the Claude add-ins for Google Slides, Google Sheets, and Google Docs. The Compliance API calls these local sessions and returns their transcripts through the local session endpoints.